**Send-to-user tool: where it goes and what the prompt says**

The send-to-user tool is an application-defined tool through which Claude passes a message to the user, useful when an application must display Claude's reports during async tool work on the Claude API. It is declared in `tools` on the first request, just as the wait tool is. The system prompt directs Claude to use it for reports on one call made before waiting on another, and to reply in ordinary text when no call is running. The Prompting Claude Fable 5 guide contains a sample, and that sample isn't specific to Claude Fable 5.